**Annotated listing: a C# request that shows Claude Opus 5.6's reasoning**

The listing below uses the Anthropic C# SDK, and the numbered comments match the notes that follow. `client` is an `AnthropicClient`.

```csharp
using Anthropic.Models.Messages;

var response = await client.Messages.Create(new MessageCreateParams
{
    Model = "claude-opus-5-6",
    MaxTokens = 16000,
    Thinking = new ThinkingConfigAdaptive { Display = Display.Summarized }, // 1, 2, 3
    Messages = [new UserMessageParam { Content = "Solve: 27 * 453" }],
});

foreach (var block in response.Content)                     // 4
{
    if (block.TryPickThinking(out ThinkingBlock? t))
    {
        Console.WriteLine($"[thinking] {t.Thinking}");
    }
    else if (block.TryPickText(out TextBlock? text))
    {
        Console.WriteLine(text.Text);
    }
}
```

**Note 1: the mode.** `ThinkingConfigAdaptive` selects adaptive thinking, where the decision about whether and how long to reason is Claude's, made dynamically. It is the recommended mode for Claude 4.6+ models and the one to pick over a token budget on Fable / Mythos 5/5.1/5.2, Opus 4.6+ and Sonnet 4.6+.

**Note 2: the assignment.** Nothing wraps the object. The property's type, `ThinkingConfigParam?`, has implicit conversions from the concrete variant classes, so the instance goes straight in.

**Note 3: the display setting.** Readable thinking is something the request opts into. Opus 4.7+, Sonnet 5+, Fable 5/5.1/5.2 and Mythos 5/5.1/5.2 default to an omitted display, meaning the thinking text is empty. Claude Opus 5.6 belongs to that group, which is why `Display.Summarized` appears here.

**Note 4: the loop.** `ThinkingBlock` entries sit ahead of the `TextBlock` in `response.Content`, so a single pass prints the reasoning first and the answer after it. `TryPickThinking` exposes `t.Thinking`, and `TryPickText` exposes `text.Text`.